**Am I right that the legal plugin's daily brief looks beyond today on the calendar, so a filing due later this week would show up?**

Yes, as long as your calendar is connected. For `/brief daily`, the `/brief` skill in Anthropic's legal plugin (anthropics/knowledge-work-plugins) tells Claude to check for upcoming deadlines this week, naming contract expirations, filing deadlines and response deadlines.

Two other things are on the calendar checklist. One is today's meetings that need legal prep, such as board meetings, deal reviews and vendor calls. The other is recurring legal team syncs. The brief's template has matching headings: Calendar Today covers meetings with legal relevance and the prep needed, and This Week's Deadlines covers upcoming deadlines and filing dates.